A developer of a recipe-planning app is writing internal notes on how each part of the system works. The app has Claude fill in a shopping-list function with arguments held to a schema, and he wonders what Anthropic keeps in order to enforce that schema, and for how long.

The feature is strict tool use on the Claude API (`strict: true` on a tool definition). Its eligibility for zero data retention (ZDR) is listed as qualified, and restrictions apply to Covered Models. His prompts are not stored, and neither are Claude's outputs. The one item cached is the JSON schema, which is kept for up to 24 hours since its last use. For his notes, that means the shopping-list tool's schema is the cached piece, with the period counted from the most recent use.